Other connections may depend on the trusted certificates already configured for self-hosted Claude Managed Agents on Kubernetes. So when you need the server to trust your own certificate authority, see first whether `server.trustedCA.configMapName` is set, and if so, extend that ConfigMap's `ca.pem` with your certificate. Only when it is unset do you run `kubectl -n cma-server create configmap cma-trusted-ca --from-file=ca.pem` and point the value at `cma-trusted-ca`. Either path ends with a server restart.